A cell lead notices that a recently added work center shows no cell in the joined plant data, although its name plainly suggests milling. He asks why it was not placed with the other mills.

The data-consolidate skill in the Claude for Manufacturing plugin assigns cells from a lookup and not from names. It maps each work center to its cell through the `Machine classes` table in the Plant context, the plant's profile, using that table's `Work centers` and `Cell` columns. When the map does not list a work center, the skill names it and leaves its cell null instead of guessing from what it is called. The blank that the cell lead sees means the `Machine classes` table has no entry for that work center.